The Airwallex Developer Model Context Protocol (MCP) server, according to its Claude marketplace listing, provides "developer lifecycle support from knowledge search, to troubleshooting, to simulations and go-live testing." That description names four activities. Knowledge search comes first, troubleshooting follows, and simulations and go-live testing close the range of work that the listing says the server supports for developers integrating with Airwallex.